An organization can start small and expand as adoption grows, for instance by opening chat and Claude Cowork to non-technical teams and Claude Code to engineering before widening access. Whatever the mix, its hard-deny rules hold on every tab. Anthropic explained on June 22, 2026 that this staged access is possible because each of the three surfaces has a separate policy key in Claude Desktop on AWS, Google Cloud, and Microsoft Foundry.